**Breaking down usage and cost by claude.ai Project or Project tag (Go)**

An administrator who wants usage and cost reports filtered or grouped by claude.ai Project, or by Project tag, gained both options in Go on 2026-12-10. Admin API support for the Project tags themselves came on the same day, as did a `delivery_health.traces` field on beta telemetry destinations. The release that delivered them was version 2.21.0 of the Anthropic Go SDK.